**Describing an agent's output shape in the Claude Agent SDK**

An agent built with the Claude Agent SDK answers in free-form text unless it is told otherwise. Structured outputs change that: the application supplies a JSON Schema, a description of the fields and types it wants, and the final result message carries validated data in a `structured_output` field.

One option on `query()` switches the feature on, and its spelling follows the language. TypeScript code sets `outputFormat`, while Python code sets `output_format`. In both languages the value is an object with two members. The `type` member holds the string `"json_schema"`, and the `schema` member holds the JSON Schema object that defines the output structure.

That schema object can draw on standard JSON Schema features. All the basic types are supported (object, array, string, number, boolean and null), along with `enum`, `const`, `required`, nested objects and `$ref` definitions.

Writing the schema by hand is optional. Zod, a schema library for TypeScript, and Pydantic, its counterpart for Python, each generate the JSON Schema from a definition written in ordinary code. They also parse the agent's response into a fully typed object, which brings autocomplete and type checking to the rest of the codebase.

Each library has its own call for producing the `schema` value. Here `FeaturePlan` stands for a Zod schema in the first snippet and a Pydantic model in the second:

```typescript
const schema = z.toJSONSchema(FeaturePlan, { target: "draft-7" });
const options = { outputFormat: { type: "json_schema", schema: schema } };
```

```python
options = ClaudeAgentOptions(
    output_format={"type": "json_schema", "schema": FeaturePlan.model_json_schema()}
)
```